An `allowed_hosts` list in a `limited` Claude Managed Agents (beta) cloud environment can skip two categories. Files, memory stores, and GitHub repositories that you attach remain available to the agent whatever the list contains. Work that your application runs needs no host either. For a support agent whose order lookup runs in your application and which reads a help center with `web_fetch`, one entry suffices, as in this Python networking value:

```python
"networking": {
    "type": "limited",
    "allowed_hosts": ["help.example.com"],
}
```